The Grafana MCP Server's tool list includes `generate_deeplink` and `get_assertions`, in addition to its tools for dashboards, datasources, alerting, incidents and annotations. By name, `generate_deeplink` concerns generating a deeplink and `get_assertions` concerns getting assertions. The Grafana MCP Server is an MCP server for Grafana, listed as a plugin in the Claude marketplace on claude.com, where it can be added to Claude.